**Q: Where exactly in its business is HCLTech using Claude?**

Under the partnership Anthropic announced on October 21, 2026, HCLTech was bringing Claude into three places, and it was designing each one with guardrails and human review. The first is a dedicated Anthropic Business Unit and Center of Excellence, through which HCLTech would build agentic solutions on Claude for its clients. The second is HCLSoftware products, select ones of which were to have Claude embedded. The third is AI Force, the platform HCLTech uses to run IT services for clients, which was to integrate both Claude and Claude Code.